A hospital-supply analytics agent on Claude Opus 5.6 has dozens of cached turns behind it when two needs appear. The team wants safer queries from now on, and the agent should know that stock figures were refreshed minutes ago and that the session closes at noon.

Both suit mid-conversation system messages, entries with `"role": "system"` appended to `messages` in the Messages API. The first is a mid-session policy change, and a persona change would work the same way. Writing it into the top-level `system` field would reprocess the entire history.

```json
{"role": "system", "content": "From now on, write all SQL as parameterized queries."}
```

The second is per-turn context that must be authoritative. Freshness notes, session deadlines and changes in tool availability need system-level weight, yet they shift too often to sit in the cached prefix, the opening part of the request that prompt caching reuses.